Tool search in the Claude Agent SDK is on by default and defers SDK MCP tools, meaning the custom tools you wrap in an in-process server with `createSdkMcpServer` (TypeScript) or `create_sdk_mcp_server` (Python). Claude sees each tool's name in a compact list and loads the full schema only on demand. If tool search is disabled, every tool in the server's `tools` array consumes context window space on every turn.